"There seem to be two ways to have the API shrink my history. Which one do I build first?" The question comes from a developer whose bicycle-repair assistant guides mechanics through long diagnostic chats.

The Claude API does offer two server-side kinds of compaction, the feature that swaps older turns for a summary written by Claude. Compaction on demand runs when the application sends a request for it. Compaction at a token threshold runs when input tokens reach a trigger that the developer sets.

Anthropic recommends on-demand compaction wherever it is available, since it covers more common use cases, so the repair assistant should begin there after confirming that its platform supports it. Both kinds are in beta, and each has its own beta header. The on-demand header is `compact-2026-09-04`; threshold compaction uses a different one.